Jun maintains a large codebase where some tests pass and fail unpredictably and some code has no tests at all. Both chores keep sliding down the list, and he wants evidence that they can be delegated at scale.

ClickHouse, the database company, offers it. In Anthropic's "The Claude Code guide for startups" (August 20, 2026), co-founder and CTO Alexey Milovidov reported that ClickHouse had turned nearly every stage of the SDLC, the software development lifecycle, into an autonomous loop. Two purpose-built agents, designed to fix flaky tests and find missing test coverage, were by then the #2 and #3 contributors to the ClickHouse repo.

A separate family of agents handles operations. The team uses Claude Code to build and iterate on those agents themselves. Among the startups interviewed, the guide found the emphasis on building loops most pronounced at ClickHouse.